**Issuing and entering the self-hosted Agent Proxy key for a Kubernetes pod**

The self-hosted Agent Proxy key for Claude Code is issued the same way for a Kubernetes pod as in the VM setup steps. Two restrictions govern how you handle the value afterward. Type or paste it in your own terminal, and enter it only into a prompt that reads it without echo, meaning the characters don't appear on screen. Bash's `read -rs KEY` is such a prompt, and the command that creates the key's Secret begins with it.